Tomás supports a mixed fleet at a logistics firm. His one-click "make me a cloud workstation" item in Claude Desktop works on the Macs, but he wrote the same short program name for the Windows laptops, which Windows doesn't accept.

The item comes from an `sshHostCommands` entry, whose `command` creates a remote machine for a Claude Code SSH session. How the program is named depends on the platform. On macOS and Linux, it can be an absolute path or a name on the `PATH` that the user's login shell exports. On Windows, it must be the absolute path of an `.exe`, `.cmd`, or `.bat` file, starting from the drive letter. In JSON, each backslash is written twice, or replaced by `/`:

```json
"command": "C:\\Tools\\acme-dev.exe create"
```

```json
"command": "C:/Tools/acme-dev.exe create"
```

Both lines name the same program, with `acme-dev` standing for his tool.